A skill that emails customers becomes a real hazard when it runs for a teammate who neither built it nor knows its assumptions. For this reason, Anthropic's Small Business plugin has Claude recommend draft-only operation for any shared skill that sends something, and name the risk precisely when a skill sends, spends or writes. Sharing is offered and needs approval, with an explanation of the recipients, the reachable data and the actions possible unattended. These instructions make up the final step of the `build-agent` skill.